**Downsides of size-based chunking**

Size-based chunking, which splits text into strings of equal length for a RAG (Retrieval Augmented Generation) pipeline built with the Claude API, has three clear downsides:

- Words get cut off mid-sentence, so one chunk can end with "signific" while the next begins with "ant".
- Chunks lose important context from the surrounding text.
- Section headers might be separated from their content.